**Does one script handle both formatting and linting in anthropic-sdk-csharp? I assumed `./scripts/lint` was the only one listed.**

The contributing guide lists two commands. Under its heading on formatting and linting, CONTRIBUTING.md in the anthropics/anthropic-sdk-csharp repository, home of the Anthropic SDK for C#, shows:

```sh
$ ./scripts/format
$ ./scripts/lint
```

Code is formatted with `./scripts/format`, and it is linted, meaning checked for problems, with `./scripts/lint`. The guide presents them in that order, format first and lint second. Both sit in the `scripts` folder next to the repository's other helpers, such as `./scripts/build` and `./scripts/test`.